Granting a colleague the right to attach a workspace to an OpenTelemetry destination works differently on Claude Platform on AWS. No Workspace Admin role exists in the Console there, so the decision rests with your IAM policy, which also settles who may manage destinations at all. An Admin API request is further limited to workspaces that belong to your AWS account in the Region it is sent to. That Region is part of the address itself, `https://aws-external-anthropic.{region}.api.aws`.